**The `slch_` channel ID**

An `slch_` ID, such as `slch_011CZkZmRt4vNq8sHbYw2KdX`, identifies a Slack channel in the Claude Tag API (beta, Claude Enterprise only) and is what you send to read that channel. You obtain it from a lookup by Slack ID. In a Slack Enterprise Grid, also try the lookup with the Grid's ID. When nothing is found, read the channel's workspace with inherited values instead.